**Q: Best way to install Claude Code on a Mac? I don't want to babysit updates.**

Use the native install, which is the recommended method for installing Claude Code. Open a terminal and run:

```bash
curl -fsSL https://claude.ai/install.sh | bash
```

The same command applies on macOS, on Linux, and in WSL. It also settles your concern about updates: a native installation of Claude Code updates itself automatically in the background, so you stay on the latest version without running upgrade commands. Homebrew is an alternative, but Homebrew installations do not auto-update, which makes the native install the better fit for what you asked.